`AnimalUnion`, an illustrative type, shows how the Anthropic Go SDK lays out a response union (a value that can be one of several variants). One flattened struct carries all possible fields of the object variants: `Owner` from both `Dog` and `Cat`, `DogBreed` from `Dog`, `CatBreed` from `Cat`, plus `JSON` metadata. Primitive values, when a union has them, get additional fields prefixed with `Of` and tagged `json:"...,inline"`.

```go
type AnimalUnion struct {
	Owner    Person `json:"owner"`     // Dog, Cat
	DogBreed string `json:"dog_breed"` // Dog
	CatBreed string `json:"cat_breed"` // Cat
	JSON     struct {
		Owner respjson.Field
		// ...
	} `json:"-"`
}
```